**Q: What does a cloud thread actually have to work with when it starts, and where do I configure it?**

In Claude Code Projects (public beta), a cloud thread is a cloud session Claude starts for one task. Every cloud thread gets three things from the project:

- **Repositories:** it clones the project's repositories.
- **Files:** it can read the project's folders and files under `/mnt/project-files`.
- **Environment:** it runs in the project's cloud environment.

The settings live in two places. Repositories and the environment are set in **Project settings > Environment**, and you can also ask Claude in the project conversation to add a repository to the project. Files and folders are managed in the project's **Context** tab.